**One question left after setup with a new token**

Was setup in the middle of a certificate authority (CA) replacement? If so, a Claude Enterprise MCP tunnel operator skips the final check after running setup with a new token. In every other case the check stands. A previously working install, paired with a new CA that setup placed under **Certificates**, signals a lost stored CA, and the follow-up for that is to switch to a CA that setup added. On a research preview tunnel, this applies starting with release 3.0.0.